If your IAM roles have fixed names, such as `anthropic-efs-ingest`, another Anthropic organization's earlier use of your AWS account can surface when you attach an Amazon S3 bucket to a workspace with the Admin API. The same check can fail at attach in other setups too, and the remedy depends on the field. A failure on `transcripts_storage` goes to your Anthropic account team, while one on `safeguards_storage` is handled as it would be at activation. In External Storage, the customer-owned storage of Enterprise Frontier Safeguards (beta), this check is `already_registered`.